**Claude tool spec: what fields go in it?**

A complete tool specification for Claude has three main parts. The `name` is the function's name, for example "get_weather". The `description` says what the tool does and when Claude should use it. The `input_schema` is the JSON schema itself, which describes the arguments the function takes. In Python, a `get_weather` tool with one required string argument can be laid out like this:

```python
get_weather_schema = {
    "name": "get_weather",
    "description": "...",
    "input_schema": {
        "type": "object",
        "properties": {
            "location": {"type": "string", "description": "..."}
        },
        "required": ["location"]
    }
}
```

Fill in each description with real detail, because Claude reads the specification to decide when and how to call the tool.